**Checking third-party plugin repos without running them**

An external Claude plugin can be validated in CI without executing anything from its repository. The clone goes into an isolated temporary directory, the checkout targets exactly the SHA pinned for that plugin, and the only check run is the static manifest check `claude plugin validate`. This procedure is external plugin validation, numbered step 30 in the `validate-plugins` composite GitHub action kept in anthropics/claude-plugins-community.